**Q: My understanding is that under the permission model Anthropic described in October 2025, Claude Code asked before running every single command, even `cat`. Correct?**

Not quite. Anthropic's October 8, 2025 article described Claude Code's existing security approach as permission-based and read-only by default, meaning that Claude Code asked for permission before making modifications or running commands. There were exceptions, however. Anthropic used static analysis to auto-allow safe commands, and it named `echo` and `cat` as examples, so those were allowed without a prompt. Most operations still needed explicit approval from the user.